Kenji maintains integrations for a courier network. Some partners will keep sending whole files of shipments after the new interface launches, and he needs to tell them how many rows went through.

Anthropic's Code Modernization Playbook handles this in its sample TypeScript REST API with a backward compatibility endpoint, `POST /api/v2/shipments/batch`. The route runs `this.authenticate` and `upload.single('file')`, then does the following:

```typescript
const shipments = req.body.format === 'csv'
  ? await this.parseCSVFile(req.file)
  : JSON.parse(req.file.buffer.toString());

const results = await Promise.allSettled(
  shipments.map(s => this.createShipment(s, req.partner))
);

res.status(207).json({
  total: results.length,
  successful: results.filter(r => r.status === 'fulfilled').length,
  failed: results.filter(r => r.status === 'rejected').length
});
```

When `format` is `'csv'`, the upload is parsed as a legacy CSV file; otherwise it is read as JSON. Records are created with `Promise.allSettled`, and the HTTP 207 response reports total, successful and failed counts.